**Session status `running` under a dynamic workflow**

`running` is the status a Claude Managed Agents session (beta) holds for as long as one of its dynamic workflow runs is running. A run is work that the agent starts and spreads across its own threads. The status holds even in gaps when none of those threads is working. In that period the only `session.status_idle` sent is one with `requires_action`, meaning no thread is working and one waits on your client. Idle runs don't hold the status: once every open run is idle, at the budget (`budget_reached`) or after an interrupt, the session can report `idle`.